Mei, a data engineer, detached a long migration job in Claude Code earlier so that it could keep working. She is now in a different conversation in the same terminal and wants to look in on the job without halting it.

She can run `/resume` and select the job, which the picker marks with `bg` as a background session, or pass its ID or name. Because that session is still running, Claude Code moves her current conversation to the background and attaches the terminal to the running one. To leave, she presses `←` on an empty prompt. That returns her to agent view, which also lists the conversation she left.

The version matters. Before v2.1.285, Claude Code refused to resume a running background session this way and told the user to open it with `claude attach` or stop it first.